A second-year associate has a filing due on Friday. Collecting cases is only half of the assignment, since the supervising partner expects a written argument that rests on the opinions and statutes themselves. He wonders whether research done in Claude can carry through to the writing stage.

According to its listing in the Claude marketplace, the Midpage Legal Research plugin is meant to be used this way. The listing says: "Use the research to develop arguments and draft briefs, motions and legal memoranda grounded in primary law." Primary law refers to the legal authorities themselves, and the plugin connects Claude to US case law, statutes, regulations and agency guidance.

The associate would research first, then use the results to build the argument and draft the brief, motion or memorandum. The plugin requires a Midpage account.